`strict` is the tool definition property behind strict tool use in the Claude API. Its job is to make the tool names and inputs that Claude produces follow your tool definitions. Four tools don't support it: the MCP connector's `mcp_toolset`, the computer use toolset `computer_toolset_20260801`, the browser use toolset `browser_toolset_20260801`, and the wait tool `wait_20261101`. All remaining tools accept it. One combination is off limits: a user-defined tool set to `strict: true` can't list a code execution caller in `allowed_callers`.